UK GDPR is the post-Brexit United Kingdom version of the General Data Protection Regulation, according to the compliance-check skill in Anthropic's legal plugin. The skill places it under ICO oversight and describes it as similar to EU GDPR with UK-specific adequacy. It is one of seven regulations the skill lists for monitoring beyond GDPR and CCPA/CPRA, and the skill notes that such requirements change frequently and should be verified with authoritative sources.